**To have Claude work through a ticket queue, I assume I send a new user message for each ticket?**

One user message can cover the whole queue. The Claude Cookbook tutorial on automatic context compaction (November 24, 2025) runs `claude-sonnet-4-6` through the Anthropic Python SDK's beta tool runner with a single prompt of numbered steps. Steps 1 to 7 each name a custom tool: fetch (`get_next_ticket()`), classify (`classify_ticket()`), research (`search_knowledge_base()`), prioritize (`set_priority()`), route (`route_to_team()`), draft (`draft_response()`) and complete (`mark_complete()`). Step 8 says to fetch the next ticket and repeat. The prompt's rules include:

```text
- Process tickets ONE AT A TIME in sequence
- Complete ALL 7 steps for each ticket before moving to the next
- Keep fetching and processing tickets until you get an error that the queue is empty
```